**Decision guide: which `media_type` does a Zoom RTMS app need?**

An app tells Zoom RTMS which media it wants through `media_type`, a bitmask sent in the handshake. According to the RTMS troubleshooting guide in the partner-built Zoom Plugin for Claude (anthropics/knowledge-work-plugins on GitHub), AUDIO is 1, VIDEO is 2 and DESKSHARE, meaning screen share, is 4.

| The app needs | `media_type` |
|---|---|
| Audio only | `1` |
| Screen share only | `4` |
| Audio and screen share | `5` |
| Audio and transcript | `9` |
| All media | `32` |

**If audio is missing,** first confirm that the value includes AUDIO (1). When it does, two other causes remain. Nobody may be speaking, in which case the app waits for a participant to talk, or audio may not be enabled in the meeting, in which case the meeting's audio settings need checking.

**If video is missing,** confirm that the value includes VIDEO (2). The remaining causes are that no video is enabled, that the codec is wrong for the frame rate, or that individual video mode is on without a participant subscription having been sent. Any frame rate above 5 fps requires H.264, whose codec number is 7:

```javascript
video: {
  codec: 7,        // H.264
  resolution: 2,   // HD
  fps: 25          // > 5 requires H.264
}
```

**If screen share is missing while someone is sharing,** requesting video is not enough, since RTMS treats screen share as separate from video. Choose a value that covers DESKSHARE (4), such as `4`, `5` or `32`.